**Help, the environment picker vanished after I sent my first message at claude.ai/code. Am I stuck with these settings?**

The disappearance is expected. The environment selector at claude.ai/code appears only until you send a new session's first message. You can still edit the environment of a Claude Code cloud session that is already running, as long as the session is your own:

1. Find the session title at the top.
2. Open the **⋯** menu that comes after the title.
3. Select **Edit environment**.

The cloud environment holds settings such as the session's network access, environment variables, and setup script. To get the selector itself again, go to the new-session screen, where it is the first control in the row under the message box.